# Prompt review: a market sizing request for Claude Cowork

**Draft submitted for review**

```text
How big is the project management software market?
```

**Review comments**

*Define the market.* Cowork, the workspace in Claude, works from a description of the market being sized. "Enterprise project management software in North America" fixes both the segment and the region.

*List the analysis you want.* A fuller request asks for TAM/SAM/SOM calculations (total addressable, serviceable addressable and serviceable obtainable market) with methodology, key market drivers and growth projections, a competitive landscape overview and investment implications.

*Name the outputs.* The draft asks a question but requests no files. Specify them: an executive PowerPoint of 10-12 slides, an Excel workbook with detailed calculations and a Markdown source document with all citations. Claude saves the finished files to your computer.

*Ask for sourcing.* Close with the instruction "Source all claims."

*Leave the method to Claude.* The prompt does not have to spell out calculation steps, because Claude handles the methodology.

*Prepare for questions.* Even after a detailed prompt, Claude may ask about market focus, geographic scope, time horizon and existing assumptions. It then builds a plan that you can review in the sidebar. This exchange makes the result more targeted and cuts down on back-and-forth.

*Competitor detail can follow later.* An overview suits the first pass. A follow-up prompt can request detailed profiles of the top 5 players, with recent product launches, funding, reported revenue if available, positioning and market share estimates.